**iManage Work in the Claude Marketplace**

iManage Work appears in the Claude marketplace at claude.com/marketplace/plugins/imanage, under the tagline "Governed knowledge. AI ready." The product on offer is the iManage Work Connector for MCP. According to the listing, this connector securely connects governed iManage content to Claude.

The listing makes three further claims about the connector. The first concerns integration: one open protocol, MCP, takes the place of custom integrations. The second concerns where documents live. They stay in iManage, and the listing says that no bulk exports or replication are involved. The third concerns control over access, which the listing describes as "permission-bound, auditable Claude access as your AI strategy evolves."

The connector supplies 14 tools, which the listing gives in alphabetical order:

1. `download_document`
2. `fetch`
3. `get_container_children`
4. `get_document_profile`
5. `get_document_versions`
6. `get_libraries`
7. `get_recent_documents`
8. `get_recent_workspaces`
9. `get_rows_from_csv_document`
10. `get_user_information`
11. `get_workspace_profile`
12. `get_workspace_templates`
13. `search`
14. `search_workspaces`

Ten of the names begin with `get_`. The other four are `download_document`, `fetch`, `search` and `search_workspaces`.